**Managed Agents: which flag turns on live previews of the agent's thinking?**

Add `event_deltas[]=agent.thinking` to the StreamEvents request, the server-sent events (SSE) stream of a Claude Managed Agents session:

```
GET /v1/sessions/{session_id}/events/stream?event_deltas[]=agent.thinking
anthropic-beta: managed-agents-2026-04-01
```

Live previews arrive as `event_start` and `event_delta` events, and they are opt-in: the `event_deltas[]` parameter is optional, and it is what requests them. It takes `agent.thinking` or `agent.message` as its value, so use `event_deltas[]=agent.message` when the agent's messages are what you want to preview. The parameter belongs to the stream endpoint, `GET /v1/sessions/{session_id}/events/stream`. Managed Agents is a beta, which explains the `anthropic-beta` header above; an API key and an `anthropic-version` header are required too.